Because a `tool.list` answer in Claude Code does not record which hook added each entry, even a `user`-tier plugin that the organization vouches for through its `enabledPlugins` id receives no special treatment there. Additions from `user`-tier hooks are dropped while managed settings hold `allowedMcpServers`. They are also dropped when the whole tool name, folded for case and separators, reads as belonging to a server or plugin the organization delivers. These are the cases in which registration through `tool.register` would be refused, and the built-in sec-default mod applies them to the listing as well.